To stop an agent's tool calls whose `file_path` begins with `/etc`, a Python application on the Claude Agent SDK can inspect each call before it runs. The check is an async callback registered under `PreToolUse`: it tests the path with `startswith("/etc")`, returns a deny decision with a reason for the model and a `systemMessage` for the user, and returns an empty dict otherwise. Here that callback is named `block_etc_writes` and limited to Write and Edit:

```python
from claude_agent_sdk import ClaudeAgentOptions, HookMatcher


async def block_etc_writes(input_data, tool_use_id, context):
    file_path = input_data["tool_input"].get("file_path", "")
    if file_path.startswith("/etc"):
        return {
            "systemMessage": "Remember: system directories like /etc are protected.",
            "hookSpecificOutput": {
                "hookEventName": input_data["hook_event_name"],
                "permissionDecision": "deny",
                "permissionDecisionReason": "Writing to /etc is not allowed",
            },
        }
    return {}


options = ClaudeAgentOptions(
    hooks={"PreToolUse": [HookMatcher(matcher="Write|Edit", hooks=[block_etc_writes])]}
)
```